Covered Models carry a 30-day data retention requirement on the Claude API. An organization avoids it only by qualifying to use those models with zero data retention. Because of this, having a legacy zero data retention (Legacy ZDR) arrangement does not automatically bring Covered Models under it. Each model in the group has its own Legacy ZDR rule, set out in Anthropic's model-specific data retention requirements, which also list the models.